# Exercises: pick a certificate approach for Claude Enterprise MCP tunnels

A tunnel stack is the software deployed for an MCP tunnel, and CA means certificate authority. For each case, decide what the team should do.

**1.** A team deploys one stack with Helm. It can supply a setup token and access to `api.anthropic.com`, and the CA key may be in the deployment.

*Answer:* Use a setup token. Four conditions call for your own certificates: no setup token or no access to `api.anthropic.com`, a CA key that must stay out of the deployment, deployment with `kubectl apply` or Kustomize, and a CA shared among clusters. None applies.

**2.** Another team uses Argo CD for two clusters and wants both on one CA.

*Answer:* Use your own certificates. One CA for several clusters is something a setup token doesn't allow.

**3.** A third team has a Linux host and asks which deployment route covers it.

*Answer:* Docker Compose. The other routes for a new install are Helm, Argo CD, `kubectl apply` and Kustomize.

**4.** The team from exercise 1 has its install running on a setup token. It now adds a cluster and wants a shared CA.

*Answer:* The setup token no longer fits, so the certificate option has to change. For a running install, that change takes a second install, which replaces the first.

**5.** Before starting, the same team asks whether your own certificates are available to it.

*Answer:* Their availability is identical to that of MCP tunnels.